**Which Claude model can answer a classifier's question**

Two limits apply when you pick the model for a custom classifier in Claude Approvals, the public beta for Team and Enterprise plans. It must support auto mode, and these runs are subject to the organization's allowed models list. Within those limits you can identify it in two ways. One is a lower-case family name like `sonnet` or `opus`. The other is an exact Claude API ID, provided the model is generally available. Either value goes in the `model` key of the classifier's definition file, `def.yml`.